Changes to a person's documents and tasks make up part of a daily or weekly catch-up. On the task side, that means new or updated assignments, followed tasks that others finished, and comments on tasks the person is involved with, all drawn from a project tracker. On the document side, it means files recently modified or shared with them and new comments on docs they own or collaborate on, drawn from cloud storage. Claude is told to gather both sets by the digest skill of Anthropic's Enterprise Search plugin.